**Q: We store conversations and replay them later, sometimes under a different account. We're upgrading from Claude Sonnet 4.6 to Claude Sonnet 5.6. Any catch?**

Yes. Thinking blocks, which hold the model's reasoning, are tied to an account on Claude Sonnet 5.6. They work in the account that generated them or in an account linked to it. Send them through any other account and the API drops them, so the replayed conversation loses that reasoning. Replay each saved conversation through the account where it originated. This is a change to check when migrating from Claude Sonnet 5, Claude Sonnet 4.6, Claude Sonnet 4.5, Claude Sonnet 4 or Claude Haiku 4.5.